The "Native Meeting SDK Multi-Platform Delivery" flow in the partner-built Zoom plugin for Claude puts UI work in a fixed order. Step two validates the default UI join/start baseline, that is, joining and starting a meeting with the default interface, on each platform. Step three adds platform-specific custom UI features, and it comes only after baseline parity has been reached across the platforms.